**Skill versus server: the parts of the Sales Analytics Agent plugin compared**

The Claude marketplace plugin Sales Analytics Agent includes both a skill and a Salesforce server, and its listing describes different powers for each.

**The skill, `salesforce-ask`**
- Its job is to guide Salesforce pipeline reviews.
- It is meant for questions about win rates, activity, bookings, renewals, slippage, demos, deals and exports.
- It also covers setup, for either Salesforce MCP (Model Context Protocol) or the CLI (command-line interface).
- It only reads.
- Its description still says to load it when someone asks for a record to be changed, and gives the purpose as checking limits.

**The included Salesforce server**
- It is not confined to reading, because it has write tools.
- It can create records, update records and delete records.
- Its reach extends to the records that the user's account can edit.
- Blocking its write tools is how the listing says to enforce read-only access.

Consider an account that can edit a given record. The skill will not alter that record, since it only reads. The server is capable of updating or deleting the record as long as its write tools remain unblocked.

**Other included components**

The listing names three further items along with `salesforce-ask`. `SessionEnd` runs at the end of a session. `PostToolUse` runs once a tool call has been made. `UserPromptExpansion` is also included, and the listing does not say when it runs.